Hana is a brand strategist, and her requests to Claude describe feelings: she wants a site that seems confident and alive. The pages that come back miss the mark, and she asks what to change. Anthropic's core insight, from its November 12, 2025 article "Improving frontend design through Skills," is to think about frontend design the way a frontend engineer would. The more an aesthetic improvement can be mapped to implementable frontend code, the better Claude can execute it. Applying this idea, Anthropic identified several areas where targeted prompting works well: typography, animations, background effects and themes. They work because each translates cleanly to code that Claude can write. Hana can recast her brief along those axes, saying what she wants from the fonts, the motion, the backgrounds and the overall theme.